A newly hired planner notices that one household's briefing is missing a number from its financial plan. The firm has an asset manager's published commentary connected, and she asks whether that material could plug the hole.

It cannot. In the Claude for Financial Advisors plugin, the `/pre-meeting` skill treats the research platform (for example Capital Group) as an asset manager's published research, read for a topic and never for the household. The subagent that reads it is handed the topics and the platform's tool names, and nothing about the client. The skill states that this research never stands in for a CRM fact, a portfolio figure, a plan value or a meeting note. The missing plan value has to come from the household's own data; where it was unavailable, the prep doc marks it "— pending [connector]".